Details of how a research run went, including which tools or connectors were available, whether anyone attended it and what was or wasn't downloaded, normally belong in `iteration_notes` in progress.json under Anthropic's asset-comps skill (anthropics/life-sciences repository). They reach the reader of the drug competitive map only when they limit a stated fact or the completeness of the competitor search; in the second case the uncovered registries, regions or kinds of source are named, along with what the list may miss. Such limits join unfound, unverified or unsearched items and reader-relevant anomaly flags in the flat list called Gaps.